**"Requested by your team" and the Requests tab**

**Requested by your team** is a section that a Claude Team plan Owner sees above the connector list in **Organization settings > Connectors**. It shows members' requests for connectors, the MCP servers listed in the Connectors Directory. Each requested connector is also listed in the **Requests** tab under **Notifications** in **Organization settings**. From either location, the Owner can enable the connector for the organization or dismiss the request.